"Open Claude" is the name of the item that gives quick access to the Claude for iOS app on iOS 18 and above. It appears in three different setup flows: customizing the Lock Screen, adding a control to the Control Center, and choosing a control for the Action button in the Settings app. In each flow, the user scrolls until "Open Claude" shows up and then selects it.